**Bad arguments from Claude: what are my options?**

*Hi all, hobby project on the Claude API. Sometimes a tool call shows up that I can't run because a required parameter is absent. Is there one official way to deal with it?*

There are two ways to respond. The first is to improve your tool definitions with more-detailed `description` values and send the request again. While you are still developing, this is the best approach.

The second keeps the conversation going. Answer the `tool_use` block with a `tool_result` that states the error:

```json
{
  "type": "tool_result",
  "tool_use_id": "toolu_01A09q90qw90lq917835lq9",
  "content": "Error: Missing required 'location' parameter",
  "is_error": true
}
```

That block goes in a `user` message. Claude may respond with a new call, so limit the retries that your loop permits.